A 500-millisecond pause, meant to give recording time to initialize, ends the startup sequence for raw recording in the Windows guide of the Zoom plugin for Claude. Before that pause, the C++ code verifies two results against `SDKERR_SUCCESS` and returns early on failure: first `CanStartRecording(false, 0)`, then `StartRawRecording()`. Both calls belong to the Meeting SDK's `IMeetingRecordingController`, which comes from `meetingService->GetMeetingRecordingController()`.

```cpp
SDKError canStart = recordingCtrl->CanStartRecording(false, 0);
if (canStart != SDKERR_SUCCESS) {
    return;
}

SDKError err = recordingCtrl->StartRawRecording();
if (err != SDKERR_SUCCESS) {
    return;
}

// Wait a moment for recording to initialize
std::this_thread::sleep_for(std::chrono::milliseconds(500));
```